**Q: The weekly call for the MCP transport folks lands at a terrible hour for me, and I have thoughts about reconnection behavior that I'd love to talk through. Am I stuck waiting until I can make a meeting?**

No, the live meeting is not the only venue. The Model Context Protocol (MCP) Transports Working Group discusses topics asynchronously in the `#transports-wg` channel on the MCP Discord, which you can reach at https://discord.gg/modelcontextprotocol. Reconnection is within the group's scope, under scalability and reliability, so that channel suits the subject. If your schedule changes, the current time and joining details for the weekly meeting are listed at meet.modelcontextprotocol.io.